A backend engineer at a travel agency gets a question in code review: where should the half-finished notes for each customer conversation be kept, and does the project need a server-side store at all?

The partner-built Zoom plugin for Claude, in Anthropic's knowledge-work-plugins repository, addresses this in the Persistence Layer of its Zoom Contact Center architecture. The layer has two parts. The first is a transient per-engagement state cache, a short-lived store kept separately for each engagement. It can sit in frontend local storage or in a backend session store. The second part is optional backend persistence, which the plugin describes as being for long-running workflows and compliance logging.

For notes that matter only during an engagement, he can use the transient cache in either location. Should the agency later add long-running workflows, the optional backend persistence is the piece to add.